**The author of a Claude Code plugin that I use says a new release is out in their marketplace. How do I pull it right now?**

Run the update command in your shell, naming the plugin and the marketplace that it came from:

```bash
claude plugin update deploy-helper@your-marketplace
```

It first refreshes the marketplace, the author's catalog of plugins, and then installs the new copy if the plugin's version has changed. The version condition is important. When an author sets `version` in `plugin.json` and pushes commits without changing it, users who added the marketplace from its repository keep the old copy, and the command prints a message such as `<name> is already at the latest version (1.0.0).`